A used-bookstore network's cataloging agents have been adding titles all afternoon, and the owner wants to undo a bad morning by returning the database to a backup that began at noon and finished at 12:40. She assumes that entries made before 12:40 are safe.

They aren't. In self-hosted Claude Managed Agents, restoring a database backup discards everything that clients have written since the backup started. The cutoff is the start time, noon, so writes made while the backup was running are lost along with the rest of the afternoon's work.

This data loss is the main cost of a restore. It applies when the restore is part of rolling back an upgrade, and it applies equally when the deployment stays on the release it already runs. The owner should weigh the afternoon's catalog entries against the benefit before starting.